When you paste a login code into Claude Code's interactive sign-in prompt and nothing appears, your terminal's paste binding is likely not reaching the input field. Try a different paste method first; in Windows Terminal that is often a right-click or Shift+Insert. If you prefer to bypass the interactive prompt, whether on native Windows, WSL2, SSH, a container, or any other terminal with this problem, use the command that takes the code from standard input:

```bash
claude auth login
```